Three rounds of prompt edits have not helped the developer of a bike-share admin panel. The first draft had an off-white background and serif headings. Adding "don't use cream" produced a new color scheme, which then came back run after run. Adding "make it clean and minimal" had a similar effect.

This pattern is typical of Claude Opus 4.8, whose default design style (cream backgrounds, serif display type, a terracotta or amber accent) is persistent. Generic instructions like these tend to move the model onto another fixed palette, and they don't produce variety.

Two approaches work reliably:

1. Specify a concrete alternative, such as exact hex colors and typography. Claude Opus 4.8 follows explicit specs precisely.
2. Have the model propose visual options before building, and let the user pick one. This breaks the default and gives different directions across runs.